Checking whether a household's accounts match its estate plan requires a factual record of how each account is titled and who it pays on death. An account's name, its type, the plan's stated wishes and a neighboring account are all ruled out as grounds for inferring that record; only a value returned by a system or provided by the advisor counts. Gathering this record from the custodian, portfolio and alternative-investment platforms is the job of Step 4, "The Accounts — What They Actually Show", in the estate-and-tax-brief skill of Anthropic's Claude for Financial Advisors plugin.